Which jurisdictions a lawyer can reach from Claude through Clio, and which features are on offer, is determined by that lawyer's plan. Clio Work is also required. These two conditions apply to the Clio plugin in the Claude marketplace, the integration for legal research, docket analysis and case strategy with Vincent, Clio's legal AI agent.